After saving a change that Claude asked for, a campsite booking system has to confirm it. The developer's draft appends the confirmation to Claude's own turn, as if Claude had said it.

The text editor tool's results travel the other way. In the Messages API, the outcome of an edit is a `tool_result` block inside a `user` message, which follows the `assistant` message holding the `tool_use` block. Its `tool_use_id` must equal that block's `id`. If Claude's call had the id `toolu_01PqRsTuVwXyZAbCdEfGh`, the Python message is:

```python
{
    "role": "user",
    "content": [
        {
            "type": "tool_result",
            "tool_use_id": "toolu_01PqRsTuVwXyZAbCdEfGh",
            "content": "Successfully replaced text at exactly one location.",
        }
    ],
}
```

The success content in Anthropic's `str_replace` example is that plain string. For a failure such as a missing file, the block carries an error message and `"is_error": true`.